`external_key_id`, the Workspace attribute for a customer-managed encryption key (CMEK) in the Anthropic Terraform provider's `anthropic_beta_workspaces` data source, follows specific rules on Claude Platform on AWS. For an AWS KMS key, the value is the key's ARN. The organization's own key must be a single-Region key in the same Region as the Workspace. If that key is outside the Workspace's AWS account, it can be attached only by updating an active Workspace. The key is validated against the Workspace when it is attached, so a key-policy problem is reported as an error on that request.